A product manager at a travel startup has weeks of feedback on a booking-page mockup in standalone Claude Design (claude.ai/design): teammates' remarks on the layout and long conversations about color choices. He plans to move the mockup to Claude and expects the discussion to come along.

It won't. Chats and comments from standalone Claude Design can't move to Claude. They stay in the standalone version and are deleted some time after it closes on December 14, 2026.

When he moves the project, it becomes an artifact in Claude, and the standalone copy turns read-only for everyone. His chats and comments remain in that copy, and he can read them there until the standalone version closes. Any decisions he still needs from those threads he should read through and note down before December 14, 2026.